**Work that "just wouldn't have been possible before"**

"The work that Claude has enabled just wouldn't have been possible before" is how one humanitarian staff member summed up Claude's effect on her organization. The speaker was Emily Joy, a director on the corporate partnerships team at Prosper Global. Her remark appears in the Claude customer story about that organization, which reports that benefits reached well past the team running CARM, the Community Accountability Reporting Mechanism that handles feedback from program participants and surrounding communities.